AI Fluency for pK-12 Train the Trainer is a course on Claude Academy that gets pK–12 educators ready to lead AI fluency training for the colleagues they work with. Its aim is that teachers can guide the transition to AI in their own schools and districts, on their own terms. Graduates of the course act as facilitators: they run a workshop in which other educators learn AI fluency.